How trial participants learn about unanticipated problems, whether individually or in aggregate, is something a protocol should explain when the question applies; if it does not, the heading is marked not applicable. In the NIH/FDA protocol template that Anthropic's anthropics/healthcare repository bundles with the clinical-trial-protocol skill, this explanation goes in Section 8.4.3, titled "Reporting Unanticipated Problems to Participants".